**Q: I keep brushing Shift+Up while editing my prompt in Claude Code and it changes my effort level. It's driving me nuts! Can I switch that off?**

You can, through Claude Code's keybindings. The effort shortcuts belong to two keybinding actions: `chat:increaseEffort` and `chat:decreaseEffort`. To turn the shortcuts off, unbind every key listed for both actions.

Make sure you cover all of them, because each direction has more than one shortcut. The level goes up with `Shift+Up` or `Ctrl+X =`, and it goes down with `Shift+Down` or `Ctrl+X -`. With the keys unbound, you still have other ways to change effort on purpose, such as running `/effort` with a level name or launching with the `--effort` flag.